**Show me a complete session-creation call with one file attached. Claude Managed Agents, Python SDK.**

The file goes in the `resources` array (`Resources` in C# and Go), next to `agent` and `environment_id`. In this beta API call, `file` is the object returned by an earlier Files API upload, and `agent` and `environment` already exist:

```python
session = client.beta.sessions.create(
    agent=agent.id,
    environment_id=environment.id,
    resources=[
        {
            "type": "file",
            "file_id": file.id,
            "mount_path": "/data.csv",
        },
    ],
)
```

The entry has three keys: `type` set to `"file"`, the `file_id` of the upload, and an optional `mount_path` that says where the file goes. That path is rooted under the session's uploads directory, so with `/data.csv` the agent reads the file at `/mnt/session/uploads/data.csv`. Amazon Bedrock sessions receive files without the Files API.